**A colleague told me MCP's logging notification was removed in the 2026-07-28 spec and that our server code is now invalid. True?**

It was deprecated, which is different from removed. The Model Context Protocol (MCP) deprecated the `notifications/message` logging notification as of protocol version 2026-07-28, under SEP-2577. The deprecation applies to both types involved: `LoggingMessageNotification`, which is the notification itself, and `LoggingMessageNotificationParams`, which is its params object. Both remain in the specification for at least twelve months, so a server that sends these log messages is still using a defined part of the 2026-07-28 schema. The feature is covered by MCP's deprecated features registry, which is the place to look for its status.